The estimate for a sports statistics provider's next project includes a risk line: "in-house certificates might be offered on different terms than the connection itself". The developer who wrote it wants Claude to query an internal match database from several clusters that trust one signing authority.

That line can be deleted. In Claude Enterprise, your own certificates have the same availability as MCP tunnels, so there is one availability question to check rather than two.

Using your own certificates means creating the certificate authority (CA) yourself and, optionally, the server certificate for the proxy of the tunnel stack, the software that you deploy. An Owner or Primary Owner adds the CA in claude.ai. It is the route this provider needs, since a setup token doesn't allow several clusters to share one CA. Once the developer confirms that MCP tunnels are available to the company, the certificate plan is covered too.